Skills for a Claude Managed Agents agent come in two kinds when attached through the Claude Console builder: Anthropic skills and custom skills. The developer attaches them from the organization's library while working through the fields of the agent definition. The builder offering this Skills field is in beta on every model.